A crossword-hint service plots token use per request. Everything is sent with `output_config={"effort": "low"}` through the Python SDK, and most points cluster near the bottom. A few fiendish cryptic clues produce spikes, and the developer files a bug saying the setting is being ignored.

Nothing is broken. Effort, the Claude Platform parameter that controls how many tokens Claude spends, is a behavioral signal and not a strict token budget. Choosing `low` does not fix a token count and does not rule out thinking, the reasoning Claude does before answering. When a problem is difficult enough, Claude still thinks at lower levels, only less than it would at higher ones.

The service should expect variation at `low` effort: significant token savings overall, with harder clues still able to draw some thinking.